A reseller wants to bundle a drone-inspection report writer and asks its maker to guarantee, for two years, that the way customers connect their own Claude organization won't change. The maker built that connection on Claude Platform OAuth, which lets an app bill a customer's Claude organization for the Claude API requests that the customer directs.

She shouldn't promise stability for that part. Claude Platform OAuth is a Beta Service, meaning prerelease software. Its endpoints, its parameters and its behavior can all change while the beta lasts, and it might not be suitable for production use. As for the terms that cover it, the service is provided under her own agreement with Anthropic, such as the Commercial Terms of Service, and under the Service Specific Terms as well.